**Troubleshooting questions for Programmatic Tool Calling traces**

These entries cover Programmatic Tool Calling (PTC) on the Claude API, where Claude writes code that calls tools from the code execution environment. They draw on the Claude Cookbook's Python expense example (November 24, 2025, `claude-sonnet-4-6`), which requires Python 3.11 or higher and Anthropic Python SDK 0.72 or later.

**Did Claude's script run, and what did it print?**
Look for the Code Execution Result content block. It gives a status line, which read "Success (exit 0)" in the example, followed by the stdout of the script.

**Which block holds the code, and which blocks are calls made by the code?**
Check the caller and the ID. Claude's script is a Server Tool Use block, marked with the caller "direct" and an ID that starts with `srvtoolu_`. Each tool call issued by that script is a Tool Use block, marked with the caller "code execution environment" and an ID that starts with `toolu_`.

**How does a Tool Use block's input relate to the script?**
The script calls the tool as a Python function and hands it one dictionary:

```python
get_custom_budget({'user_id': emp_id})
```

For employee `ENG003`, the matching Tool Use block showed the input `{"user_id": "ENG003"}`.

**How does the script read a field from a tool result?**
It parses the result first. With the tool results collected in `budget_results`, the example's code did this for each index `i`:

```python
budget_info = json.loads(budget_results[i])
actual_budget = budget_info['travel_budget']
```

The field lookup happens on the output of `json.loads`, and the script imports `json` at the top for this purpose.